# How to screen an incoming Zoom webhook request

The webhook example in the Zoom plugin for Claude (guide "Retrieve Meeting Details and Subscribe to Events," in `anthropics/knowledge-work-plugins`) puts each request to `POST /webhooks/zoom` through three checks, in the order below.

**1. Answer the URL validation challenge.** When the body's `event` is `endpoint.url_validation`, reply immediately, ahead of any signature check. Hash `payload.plainToken` with HMAC-SHA256, keyed by `ZOOM_WEBHOOK_SECRET`, and return the original token together with the hex digest:

```javascript
if (req.body.event === 'endpoint.url_validation') {
  const hash = crypto
    .createHmac('sha256', process.env.ZOOM_WEBHOOK_SECRET)
    .update(req.body.payload.plainToken)
    .digest('hex');

  return res.json({
    plainToken: req.body.payload.plainToken,
    encryptedToken: hash
  });
}
```

**2. Verify the signature.** Read the `x-zm-signature` and `x-zm-request-timestamp` headers. Assemble the string `v0:${timestamp}:${JSON.stringify(req.body)}`, take its hex HMAC-SHA256 with the same secret, put `v0=` in front, and compare the result with `x-zm-signature`. If the two differ, respond with HTTP 401 and the text "Invalid signature".

**3. Drop events for meetings you are not tracking.** The example labels this step CRITICAL, and the guide notes that webhook subscriptions deliver events for all meetings in the account. `trackedMeetings` is the set of meeting IDs that the server has chosen to follow. An event for any other meeting is skipped, but the server still acknowledges it with HTTP 200:

```javascript
const meetingId = String(payload.object.id);

if (!trackedMeetings.has(meetingId)) {
  return res.status(200).send();
}
```

A request that gets past the signature check and the filter goes on to event-specific handling.